content-editorial-revision is an Agent Skill in the Content Writer Skills - Automations.app plugin for Claude that works on drafts that already exist. It revises them for argument, structure, clarity, tone and precision. The listing sets a limit on those edits: the skill revises without silently changing factual meaning, the author's intent or approved legal wording.